**Planning worksheet: counting issuers, rules, and service accounts**

*Situation.* An operator runs three self-managed kubeadm clusters, all reporting the issuer URL `https://kubernetes.default.svc.cluster.local`, which is not reachable from the public internet. In each cluster, the namespaces `search` and `ingest` need the Claude API through Workload Identity Federation (WIF), the exchange of a Kubernetes service account token for an Anthropic access token.

*Step 1: federation issuers.* A federation issuer registers a cluster's issuer URL and its JWKS, the keys for validating token signatures. These clusters need `inline` mode, where the keys are pasted in. An inline-JWKS issuer should cover a single cluster even when the URL is shared, so the count is three, each holding one cluster's JWKS.

*Step 2: federation rules.* A rule's `match` block should be as tight as the use case permits. Each namespace gets a distinct rule instead of a widened one, and every rule binds only to its own cluster's issuer through `issuer_id`. Two namespaces across three issuers give six rules.

*Step 3: Anthropic service accounts.* `search` and `ingest` do not share one. If a third namespace joins later, it receives a new rule and a new Anthropic service account.

*Step 4: upkeep.* Inline keys are the operator's responsibility when a cluster rotates its signing key, which is rare and typically happens during upgrades. A JWKS key mismatch is the most frequent Kubernetes-side reason for failed exchanges. The repair is to refetch the keys from the affected cluster and update that cluster's issuer with the contents of the `keys` array:

```bash
kubectl get --raw /openid/v1/jwks
```